Beyond its app and release tools, the IronFlock connector for Claude lists `execute_sql`, `create_alarm`, `delete_alarm`, `delete_transform` and `estimate_project_cost`. Two tools concern appliances, `get_appliance_health` and `get_appliance_logs`. The list also holds `docs_search`, `ask_board_builder`, `describe_chart_types`, `get_dashboard_details` and `get_dashboard_image`.